# Briefing: Installation Settings in the Claude Platform's Organization Plugins API

**Context.** The beta organization Plugins API sits under `/v1/organizations/plugins`. Besides creating, getting, updating, listing and deleting Plugins, it offers endpoints for three things attached to a Plugin: versions, shares and installation settings. This briefing covers the last of these.

**What they are.** Installation settings apply to an organization-owned Plugin and say which members it is for. Each one is aimed at a target, which is either the whole organization or one RBAC Group. The union type `BetaPluginInstallationTarget` reflects this: it is a `BetaPluginTargetOrganization` or a `BetaPluginTargetRBACGroup`.

**The three endpoints.**

```
GET    /v1/organizations/plugins/{plugin_id}/installation_settings
POST   /v1/organizations/plugins/{plugin_id}/installation_settings/{target}
DELETE /v1/organizations/plugins/{plugin_id}/installation_settings/{target}
```

The `GET` call, List Plugin Installation Settings, returns a Plugin's settings with the most recently created one first. The `POST` call, Set Plugin Installation Setting, does two jobs: it sets a setting for the target or changes the one already there. The `DELETE` call, Remove Plugin Installation Setting, uses the same path as the `POST` and takes away the Plugin's own setting for that target, whether the target is the organization as a whole or a single RBAC Group.

**The preference type.** The API defines `BetaPluginInstallationPreference` as one of four strings: `"auto_install"`, `"available"`, `"not_available"` or `"required"`. The two multi-word values are written with underscores.